Whether `${CLAUDE_PLUGIN_ROOT}` needs quotes in a Claude Code plugin hook depends on whether a shell interprets it. With a shell in play, double quotes keep the expanded path together as a single word, as in `"command": "\"${CLAUDE_PLUGIN_ROOT}/scripts/format.sh\""`. Without a shell, every value arrives as exactly one argument, so quotes are unnecessary. The deciding field is `args`: omit it and `command` goes through a shell, supply it and the shell is skipped.